**If I reject a tool call, does the agent ever learn why?** I'd like it to try a different approach instead of giving up. Also curious what happens on the allow side. This is Claude Managed Agents.

The agent does see your reason. After a `user.tool_confirmation` event with `result` set to `"deny"`, the tool doesn't run, and the agent receives a tool result stating that the call was rejected. That result includes the text you put in `deny_message`, so you can name the alternative there.

With `"allow"`, the tool runs. Custom tools, the ones your own application executes, need one more step: your code runs the allowed call and sends back its result. The session continues once you have resolved every blocking call. Managed Agents is in beta.